**Preparing a cloud account for self-hosted sessions**

Before a Claude Code self-hosted environment (public beta on Team and Enterprise plans) can call models in your cloud account, the account needs model access and a narrowly scoped policy or role. On Google Cloud's Agent Platform, that means enabling the API, requesting model access, and building a custom role whose single permission is `aiplatform.endpoints.predict`. On Amazon Bedrock, it means submitting use case details and writing an IAM policy scoped to the sessions' inference profiles and their underlying foundation models, for the actions `bedrock:InvokeModel` and `bedrock:InvokeModelWithResponseStream`.